Two limits narrow where Claude Tag's Amplitude API key and secret key get used, and only one is automatic. The path limit, `/api/`, is in place from creation and keeps the pair away from other parts of `amplitude.com`. The method limit has to be added by the admin, who chooses **Edit** from the Amplitude row's menu under **What's in it** in the bundle, clears **All methods**, picks `GET`, and clicks **Save**. That setting is **Methods** in the **Edit connection** dialog.